A district curriculum reviewer checks picture descriptions by searching them for the correct answer. When the answer is absent, he approves the item. A colleague tells him that this test misses leaks, and he asks what to look for instead.

The output guidance of the `k12-check-for-understanding` skill, in Anthropic's anthropics/k12-teacher-skills repository, gives a different test. A figure description gives an item away when it names the property the question asks for: the count, the position, the identity or the comparison. According to the guidance, this happens whether or not the answer itself appears in the text.

Its coin example shows the gap. If the question is what a coin is worth, calling it "a dime" never states the value, yet it names the identity that the student was supposed to recognize. The reviewer's search would pass that description, and the skill's rule would reject it.